**"Claude desktop app" in Settings > Account**

**Claude desktop app** is the name under which Claude Desktop's sign-ins appear at claude.ai under **Settings > Account**. On that page, each member of an organization can log out of their own sign-ins. The page matters to people who use Desktop's SSH sessions, which run Claude Code on a remote machine, because with a Claude account those sessions run on sign-ins that can last up to 30 days.